**Reference card: exact names for operating risk detection**

Risk detection checks agent sessions in self-hosted Claude Managed Agents and flags risky ones. Operators type the identifiers below, each listed with the condition attached to it.

**Server settings**

| Key | Environment variable |
| --- | --- |
| `console.timezone` | `CMA_CONSOLE__TIMEZONE` |
| `risk_detection.retention_age` | `CMA_RISK_DETECTION__RETENTION_AGE` |
| `risk_detection.serve` | `CMA_RISK_DETECTION__SERVE` |

A double underscore separates the two parts of each variable name. Deployments on Docker Compose or Kubernetes should use the left column, in the settings file, and not the variables.

**Email**

`mail.recipients` holds the addresses that receive risk detection email. Someone who wants to stop receiving it asks an administrator to remove the address and apply the change. The list can't be left empty, since the server then fails to start. To end email for everybody, delete the whole `mail` section.

**Inference providers**

Risk detection works with the Claude API, Amazon Bedrock, Claude Models on Google Cloud (Google managed), and Microsoft Foundry. The last two have an extra step.

On Google Cloud, the organization policy to edit is:

```
constraints/vertexai.allowedPartnerModelFeatures
```

The value to allow in it is:

```
publishers/anthropic/models/claude-haiku-5-5:structured_outputs
```

On Microsoft Foundry, compare your deployment's name with the model ID. If they differ, map the model ID.

One more value deserves recognition on sight. When `inference.provider` is `gateway`, users see the **Risk detection** page, but each check fails immediately.